`target = (ROOT / args["path"]).resolve()` turns the path from a Claude API tool call into a resolved location that Python can compare with the project root. Here `block` is a `tool_use` block, `args` is its validated input, and `run_tool` is the application's own function. A target outside `ROOT` produces an error result, and any other target is passed on in resolved form.

```python
from pathlib import Path

ROOT = Path.cwd().resolve()

target = (ROOT / args["path"]).resolve()
if not target.is_relative_to(ROOT):
    result = {"type": "tool_result", "tool_use_id": block.id, "is_error": True,
              "content": "path escapes the project root"}
else:
    result = {"type": "tool_result", "tool_use_id": block.id,
              "content": run_tool(block.name, {**args, "path": str(target)})}
```